A front-end developer named Olu is sent a link to a colleague's interactive prototype. It runs code in his browser while he is signed in to Claude, and he wonders whether that code could get at his session.

Claude Design is built to prevent this. Project previews in Claude Design run inside a sandboxed iframe, an embedded frame with restricted reach, and that frame is served from a separate content domain operated by Anthropic. The sandboxing helps each project preview stay in its own space, apart from other previews. Code inside a preview can't reach Olu's Claude account, his login, or the editor. He can open the prototype and click through it, and whatever the preview's code does, those three things stay out of its reach.